**I'm an `admin` on our Claude organization and got an email from Anthropic that a storage bucket failed. We've never set up encryption keys, so why me?**

Your role is the reason. When a bucket used as customer-owned storage fails Anthropic's daily check, or recovers, Anthropic usually emails the organization members whose role lets them manage encryption keys, and `admin` is one such role. What counts is the permission: the organization doesn't need to have an encryption key for these emails to go out.

The emails accompany the `external_storage.failed` and `external_storage.recovered` events of organization webhooks (beta on the Claude API). They're sent usually rather than always, so don't treat a quiet inbox as proof that a bucket is healthy.